**I closed the panel on the right of my Claude Code project and now I can't see my threads. How do I get it back?**

That panel is the Overview pane. It sits beside the project conversation and tracks the project's threads, the parallel sessions Claude starts for your tasks. It's already open the first time you open a new project. After you close it, click the side panel button at the top right of the project to reopen it.

You don't have to keep it open to catch blocked work: while the pane is closed, that button shows a dot when a thread is waiting on you. Projects are in public beta on Pro, Max, Ultra, Team, and Enterprise plans, at claude.ai/code and in the desktop app.